**Q: My retry script for a Claude batch knows that an item was refused, but it has no idea what text that item was. How do I join a result back to its prompt?**

Join on `custom_id`. Entries in Claude Message Batch results carry that ID, but they don't include the original request, so the prompt has to come from data you kept. In Python, a dictionary keyed by `custom_id` does it:

```python
client = anthropic.Anthropic()
batch_id = os.environ["MESSAGE_BATCH_ID"]
prompts = {
    "question-1": "How do I prevent buffer overflows in C?",
    "question-2": "What does a firewall do?",
}

for entry in client.messages.batches.results(batch_id):
    result = entry.result
    if result.type == "succeeded" and result.message.stop_reason == "refusal":
        original = prompts[entry.custom_id]
```

The batch ID must belong to a batch that has ended, and `original` is the text you resend to another model.